# Statelessness in the Model Context Protocol: SEP-2567

SEP-2567, titled "Sessionless MCP via Explicit State Handles", is a Standards Track proposal for the Model Context Protocol (MCP). Peter Alexander both authored and sponsored it. It was created on 2026-03-11, was submitted as PR #2567, and has reached Final status.

The proposal takes the session concept out of the protocol, and the `Mcp-Session-Id` header goes with it. In session-based MCP, a server could keep state implicitly and scope it to the session. SEP-2567 replaces that arrangement with explicit state handles. A handle is an identifier that the server mints, and the model carries it and threads it through the calls that follow.

A companion proposal supplies the other half of the change. SEP-2575 removes the `initialize` handshake, which used to establish the protocol version and the optional capabilities of each side once per session. That information instead travels with every request. With the handshake removed by SEP-2575 and sessions removed by SEP-2567, MCP is stateless at the protocol layer.

Handles are easy to mistake for a new protocol feature. SEP-2567 defines no schema and no wire format for them, and it describes them as a pattern for designing tools. What changes in the protocol itself is only that sessions disappear, after which handles are the way to express state that spans several calls.

Final status also limits how the proposal should be read. It is kept as a historical record of the design as accepted, so protocol changes made after finalization do not appear in it. An implementer who needs authoritative requirements should take them from the current MCP specification and its changelog.